# Worked Example: Missing Events in a Zoom Contact Center iOS Chat

Suppose a developer has added Zoom Contact Center chat to an iOS app. The chat UI opens, but the app misses events, and after a context switch a draft message disappears. The developer turns to the Contact Center iOS preflight runbook from the partner-built Zoom plugin in Anthropic's anthropics/knowledge-work-plugins repository.

**Probing.** The runbook lists three quick probes. The first checks that engagement context/status APIs return valid values, and here they do. The second checks that the start/end flow works once end-to-end for the target channel, and it passes too. The third checks that listener callbacks fire on switch and end events without stale state. This one fails.

**Diagnosing.** For missing events, the runbook's decision tree names two causes: the listener was registered too late, or it detached unexpectedly. The developer compares the code with the runbook's lifecycle order. That order is to initialize the SDK context early, then get the channel service and register listeners or delegates before actions, then authenticate or log in where required, and finally start or fetch the channel UI and handle engagement status transitions. In this app the listener is registered only after the UI starts, so the developer moves registration ahead of that action.

**Fixing the state.** The app also stores everything as though only one engagement will ever exist. The runbook advises against that assumption. The developer now tracks state by `engagementId`, keeps service and channel state isolated for each active engagement, and handles context-switch events so that draft and chat workflow state survive. Rerunning the third probe shows whether the changes worked.